The **Who can link** setting of an app keeps its effect on requests that need no organization. In signing in with Claude, a Beta Service, a request with nothing but sign-in scopes (`openid`, `email`, `profile`, `offline_access`) and no `connection_type` doesn't need an organization, and the person isn't asked to select one on the approval page. **Who can link** can nevertheless limit sign-in to members of your organization.